A `web_search_tool_result_error` takes the place of the result list when a search by the Claude API's web search tool fails, for example on hitting a rate limit. The HTTP status stays 200. Inside the body, the `content` of the `web_search_tool_result` block is this single object, and its `error_code` names the cause.

```json
{
  "type": "web_search_tool_result",
  "tool_use_id": "srvtoolu_a93jad",
  "content": {
    "type": "web_search_tool_result_error",
    "error_code": "max_uses_exceeded"
  }
}
```